A collector's assistant bids on vintage guitars at online auctions, and a placed bid is binding. The collector pressed stop, yet the developer's bidding code carried on and submitted.

When the server closes a call early in a Claude Managed Agents session with async tools, it writes an error result and ignores a later answer. For a custom tool, that result is a `user.custom_tool_result` that you didn't send. Your own code keeps running, so check for a result before each step that can't be undone. In Python, with stream events as `event`, the tool call as `call` and your own `place_bid`:

```python
if event.type == "user.custom_tool_result":
    closed.add(event.custom_tool_use_id)

# in the tool, just before bidding
if call.id not in closed:
    place_bid(call)
```

A self-hosted worker can still run a closed call, so don't rely on the close to prevent the bid there.